**Why does changing `percent` not move my spend figure in Claude Desktop?**

*In our LLM gateway's `/api/oauth/usage` response I bumped `percent` on the `spend` entry to 80, yet Claude Desktop still shows 54%. Is it caching?*

The likely cause is that you edited a field Claude Desktop doesn't read for spend. In a `limits` entry, `percent` is the share used on a scale from 0 to 100, and it drives the `session` (5-hour) and `weekly_all` (weekly) limits. For a `spend` limit, the app takes the share from `utilization` inside the `extra_usage` object. Update that value:

```json
"extra_usage": {
  "is_enabled": true,
  "monthly_limit": 50000,
  "used_credits": 40000,
  "utilization": 80,
  "currency": "USD"
}
```

All five `extra_usage` fields are required, or the spend limit doesn't show.